A property manager spends her mornings retyping tenant details from one web portal into another. She wants something that can look at the page she already has open and do the clicking and typing, while she stays in charge of what happens.

Claude in Chrome fits that need. It is a Google Chrome extension that reads the page the user is signed in to, then clicks, types and fills forms. The user decides what happens next, so she directs the work and Claude carries out the steps in her browser. Anthropic describes the aim as an end to copying, pasting and switching tabs.

The condition is the plan: Claude in Chrome is available on all paid plans. If she is not on a paid plan, she needs to upgrade first.